Moving requests from `claude-opus-5-5` to `claude-opus-5-6` would not reach a separate set of limits in the organization that Anthropic's Rate Limits API example describes. Both IDs belong to the same rate limit group, even though the group's label reads only "Claude Opus 5.5". A label, held in `group.display_name`, may name fewer models than the entry covers, so matching on it can miss a model such as Claude Opus 5.6. To see which Claude models count against an entry's limits, read the entry's `models` field.